# Centralized configuration in Claude Code

An organization that wants every developer's Claude Code to follow the same configuration has two approaches. They differ in where the configuration comes from.

**Server-managed settings** are delivered from Anthropic's servers. An Owner defines the configuration in the claude.ai console, and the organization needs no device management infrastructure to distribute it. Claude Code clients fetch the settings automatically, provided two conditions hold: the user authenticates with an eligible credential, and the platform is one where server-managed delivery is supported.

**Endpoint-managed settings** are deployed directly to the devices. They arrive through mobile device management (MDM) configuration profiles, through native operating system policies (managed preferences on macOS, the registry on Windows), or through managed settings files.

## How server-managed delivery works over time

Claude Code fetches server-managed settings when it starts and refreshes them hourly while the session runs. A change that an admin saves therefore reaches a given client at that client's next startup or its next hourly polling cycle.

## Prerequisites for the server-managed approach

Three things must be in place:

- The organization is on a Claude for Teams or Claude for Enterprise plan.
- The person who views and edits the configuration holds the Owner or Primary Owner role in the Claude organization.
- There is network access to `api.anthropic.com`.

A company on Claude for Teams whose developers work on unmanaged laptops can meet these three requirements and configure Claude Code centrally without enrolling any laptop in MDM.